**Haiku and Sonnet as lower-cost choices for usage credits**

Anthropic's most efficient Haiku model and its most recent Sonnet model are the recommended picks for most tasks when a paid Claude plan subscriber (Pro, Max, or Ultra) wants to control usage credit costs. Both provide excellent performance at lower token costs than Opus models. Model choice matters because usage credits, which let work continue after a plan's included limits run out, are billed at standard API rates.